Claude in Chrome, the Chrome extension for paid plan users, reads the browser visually. It recognizes an interface the way a person does, through buttons, forms, navigation menus and content areas. It also understands what those controls do. Claude knows that "Archive" in Gmail removes emails from the inbox, that "Share" in a document grants other people access, and that a form field labeled "Email" expects an email address.